Two services at a logistics company call the Claude API with a long cached prompt. One is a dispatcher's chat panel, where the first question each morning is sluggish. The other is an overnight job that summarizes delivery logs while nobody watches. An engineer proposes loading the prompt ahead of time for both.

That technique is pre-warming the prompt cache: getting the prompt's prefix into the cache before the real request arrives, so that the request gets a cache read and a shorter time to first token. For latency it is worthwhile only where the first request after a quiet spell is visible to a user.

The dispatcher's panel qualifies, because a person sits through that slow first answer. The overnight job does not, since no one sees its first request. Pre-warming is billed, so the engineer should apply it to the panel alone and list its cost beside the seconds saved.